**Activity Feed shows a chat was created. Where's the text?**

The Compliance API Activity Feed doesn't hold it. The feed records who did what and when: authentication, chat creation, file uploads, project changes, administrative actions, and similar resource events. Prompt text and model responses inside chats or messages are not captured there.

For message bodies and file contents, call the Compliance API's chat, message, and file endpoints. Those calls need a Compliance Access Key, a key type created in claude.ai by the primary owner or an organization owner, and the key must carry the `read:compliance_user_data` scope. These endpoints serve Claude Enterprise content only.